An agent built with the Claude API, where Claude receives a goal and tools and picks its own steps, can adapt its approach based on user feedback and preferences. A rigid workflow, with its steps fixed in advance, would find that difficult to achieve. This adaptability is what makes agents powerful for building dynamic applications that respond to their users.